**Runtime package runners for Agent Skills: `uvx`, `pipx`, `npx`, `bunx`, `deno run`, `go run`**

`uvx`, `pipx`, `npx`, `bunx`, `deno run` and `go run` are tools that resolve dependencies automatically at runtime. An Agent Skill can use any of them in its `SKILL.md` instruction file to call an existing package as a one-off command, which removes the need for a `scripts/` directory. `uvx` and `pipx` serve Python, `npx` serves npm and Node.js, `bunx` serves Bun, `deno run` serves Deno, and `go run` serves Go.

```bash
uvx black@24.10.0 .
npx eslint@9 --fix .
```